An operations agent can restart servers, and after a near miss the team decides it must lose that ability immediately. Their rule so far has been that sessions in progress keep their old prompt and tool list, which would leave dozens of live sessions able to restart machines.

That rule exists because of Claude's preserved thinking: the Claude API's prefix check verifies that the conversation before each replayed `thinking` block is unchanged, and editing `system` or `tools` is a change. Safety changes still have to reach running conversations, and they can do so by appending.

To withdraw the restart tool, the team appends a `tool_removal` block to each live session. To change an instruction, they append a system message. The `system` and `tools` last sent stay as they were, while new sessions start from the updated versions.